# Design Note: Tool Loading for a Growing MCP Host

**Scope.** Our agent is a Model Context Protocol (MCP) host whose server list keeps growing. MCP's client best practices offer two scaling patterns: progressive discovery, which decides when tool definitions reach the model's context, and programmatic tool calling, which decides how tools get invoked. This note covers the first.

**Trigger.** The recommended approach is a threshold set as a share of the context window, for example somewhere from 1% to 5%. We choose 3%. The host loads definitions normally and changes over to progressive discovery when they reach that level.

**Structure.** Past the threshold we follow the common three-layer implementation:

- *Catalog*: the model searches the available capabilities.
- *Inspect*: it fetches the full definition of one tool.
- *Execute*: it calls that tool with complete knowledge of the interface.

This layering is independent of how retrieval works. Embeddings, subagents and other strategies replace the mechanism in the catalog layer while following the same principle, so we can revise search later without abandoning the design.

**Retrieval.** We start with a hybrid strategy, meaning a combination of approaches. Our version scores each tool across a keyword ranking and an embedding ranking. A hybrid can also choose among strategies according to the use case or query, which leaves room to extend it.

**Alternative considered.** In a subagent-based strategy, a secondary model selects the tools for the task, and it is often a small and fast model such as Claude Haiku or Gemini Flash. This usually works very well. We deferred it because it can be more costly than embedding-based or keyword-based solutions.